No stitching is needed when a chat in the unified Claude experience goes on in a session in the cloud, because the Compliance API hands a Claude Enterprise organization a single chat. What Claude did in that session can be read in each message's `content`, subject to documented exceptions that chat messages leave out. Tool output, which may include connector text kept in a file, sits in `tool_result` blocks. Each one is matched through `tool_use_id` to the block holding the tool's `name` and `input`, the `tool_use` block.